Rosa maintains an internal agent that updates changelogs, built on the Claude Agent SDK in Python. After a teammate added several hooks, the agent stopped being able to edit files, and nobody knows which callback is refusing.

The place to look is the set of `PreToolUse` hooks, the callbacks that the SDK runs before a tool call. Rosa should log the permission decision and the reason that each one returns, then search that log for `'deny'`. The logged reason points to the responsible callback.

She should also check every matcher, the pattern that the SDK tests against the tool name. An empty matcher matches all tools, so a blocking hook registered that way reaches calls it was never meant to judge. A narrower registration limits it:

```python
hooks={
    "PreToolUse": [HookMatcher(matcher="Write|Edit", hooks=[protect_env_files])]
}
```

Here `protect_env_files`, her team's blocking callback, runs only for `Write` and `Edit` calls.